**The `id` of a Claude Tag Slack channel**

`id` identifies a Slack channel set up for Claude Tag in the beta Claude API, and it starts with `slch_`. It stays the same for as long as the channel is set up, with one exception: a channel that is not configured can get a new one. Removing a channel and setting it up again also gives it a new `id`. The old identifier keeps returning 404, so the channel has to be looked up by its Slack identifiers. `created_at` holds steady for as long as `id` does.